A warehouse assistant written in Java has a class named `InventoryLookupV2Handler` that Claude can call as a tool, a function the application runs at Claude's request. The dispatch code compares incoming tool calls against the string `check_stock`, and it never finds a match. Renaming the class would touch dozens of other files.

The mismatch comes from the default naming rule in the Anthropic Java SDK: a tool's name is the simple name of its class converted to snake case, so `GetWeather` becomes `get_weather`. The `@JsonTypeName` annotation on the tool class overrides that default, and the SDK uses the value as written.

```java
@JsonTypeName("check_stock")
static class InventoryLookupV2Handler {
    public String sku;
}
```

After the class is registered through `addTool()` on the beta `MessageCreateParams` builder, Claude's tool calls carry the name `check_stock`, and `toolUseBlock.name()` returns it.